# Design note: what our MCP weather server returns

**Context.** We are building a Model Context Protocol (MCP) server for protocol version `2026-07-28` that exposes a `weather_current` tool. This note records the two responses that describe the server to clients.

**`server/discover`.** All MCP servers must implement this method, which gives a client the server's identity, capabilities and supported versions in one request. We cannot assume that clients call it. It is optional on their side: each request has the same `_meta` fields, so a client may send any request directly and deal with a version error if it gets one.

Our result follows the standard example shape:

- `"resultType": "complete"`
- `"supportedVersions": ["2026-07-28"]`
- `capabilities`, which in the example is `{"tools": {"listChanged": true}, "resources": {}}`
- `_meta` with `io.modelcontextprotocol/serverInfo`, holding `name` and `version`
- the caching fields `"ttlMs": 3600000` and `"cacheScope": "public"`

Discovery responses are typically cacheable. Clients may reuse ours and need not run discovery for every request.

**`tools/list`.** Clients send this method, with the standard `_meta` fields in `params`, to learn which tools exist before trying to use them. The result is also marked `"resultType": "complete"` and has `serverInfo` in `_meta`. Its caching values in the example are `"ttlMs": 300000` and `"cacheScope": "public"`, a shorter freshness hint than discovery's. Every item in the `tools` array supplies `name`, `title`, `description` and `inputSchema`.

**Input schema.** An `inputSchema` is an object schema that describes parameters under `properties` and names the mandatory ones in `required`. For `weather_current`, the string `location` is the sole member of `required`. The string `units` stays optional, with `"enum": ["metric", "imperial", "kelvin"]` and `"default": "metric"`.